**Q: So our admin switched off "Allow access to the MCP connector" in the Claude Console. I guess MCP tools are dead for us entirely?**

They aren't. The setting blocks the MCP connector (beta), so Messages API and batch requests with `mcp_servers` fail and Claude Managed Agents sessions lose MCP servers. It has no effect on Model Context Protocol (MCP) clients that you run yourself.

To keep using MCP tools, manage the connection in your own code and use the Anthropic SDK's client-side MCP helpers, which convert MCP types into Claude API types. In Python, `async_mcp_tool(tool, mcp_client)` from `anthropic.lib.tools.mcp` converts a tool for `client.beta.messages.tool_runner()`. The TypeScript, C#, Go, Java, PHP and Ruby SDKs have helpers as well; the Rust SDK does not.